**Users on flaky connections lose Claude's streamed replies halfway. Which error type signals the dropped connection in each SDK?**

A connection lost in mid-stream needs a dedicated handler, and the type varies:

- **Python:** catch `httpx2.TransportError`, raised when the connection drops or stalls. `httpx2` is the HTTP library that the Claude Python SDK uses.
- **C#:** catch .NET's own `IOException` from `System.IO`.
- **TypeScript:** it depends on how you stream. `client.messages.stream()` gives you `AnthropicError`, whereas `stream: true` surfaces the runtime's own error, such as `TypeError`.

The usual catch-all classes, `APIError` in Python and TypeScript and `AnthropicException` in C#, don't cover a dropped stream. The pre-response classes `APIConnectionError` and `AnthropicIOException` apply to failures before a response arrives.